**What order do things go in before I try Continue with Claude on claude.ai?**

First-timer here. I have code on a branch and nothing else.

**Answer:** Start away from claude.ai. Set up sign-up from your connector (the beta feature where Claude's dialog box offers **Continue with Claude** to people adding your connector) and check the result on your test server.

After that works, deploy the changes to the authorization server that your listing uses. From this point on, the app that matters is the OAuth app your live server uses. Both the claude.ai test and Anthropic's review go through that app, so leave your test app aside when you open the Claude Console for those steps.